"Just swap the model ID" reads the upgrade ticket for a recruiting tool that sorts résumés. One job uses Claude Opus 4.5, another used Claude Sonnet 4.5, and both begin Claude's reply with a typed `{`.

The ticket underestimates the work. That typed opening is a prefill, an `assistant` message placed last in `messages`. On Anthropic-operated platforms, Claude Opus 4.5 is deprecated and Claude Sonnet 4.5 is retired, and the recommended replacements for both don't accept a prefill. The Messages API would return a 400 error.

The migration has to end `messages` with a `user` message and adopt an alternative. Structured outputs make the response follow a JSON schema, which suits this tool. For another format or for no preamble, the system prompt (the `system` field) carries the instruction, but it doesn't guarantee how the response starts, so the code should check the text.